**Q: With several skills in the CrowdStrike Falcon Foundry plugin, how does Claude end up with the right one for my request?**

The plugin includes a component called a skill router. It detects when a request has Foundry-related intent, meaning it concerns work on a Falcon Foundry app, and it loads the right skill before Claude starts working. The router chooses among the ten specialized skills that the CrowdStrike Falcon Foundry plugin contains, which span the app lifecycle from scaffolding through deployment and end-to-end testing. Because the loading happens first, the matching skill is in place when work on the request begins.